Atlassian Forge Skills is a Claude marketplace plugin whose scope goes beyond scaffolding and deploying apps. It also covers pre-deploy review, meaning review before deployment, and systematic debugging for Atlassian Forge. The listing names these two tasks among the things handled by the plugin's Forge-focused skills and MCP configuration.